**An accepted request doesn't prove the reasoning survived**

A currency agent on `claude-sonnet-5-5` reasons about a conversion, calls a rate tool, and receives the result. Its loop removed all reasoning content from the assistant message before resending it, and the Claude API raised no complaint. Claude has still lost the reasoning that led to the call. The content that was removed is the set of thinking blocks, and the fix is to send the assistant message back exactly as it arrived, which lets Claude pick up where its reasoning left off.